The minimum version under the HIPAA configuration, an organization setting on Claude Enterprise plans, is enforced by Anthropic's servers. For organizations that have the configuration, the servers reject requests from Claude Code and Claude Desktop versions older than the minimum, which is v2.1.285 for Claude Code and v2.19675.0 for Claude Desktop. Anthropic raises the minimum over time. A single update before rollout therefore doesn't settle the matter, and administrators need to keep both apps updated.